**Q: To cover September 1 through 7 in a Claude usage query, should the end date be the 7th? And how do I split it by model for each day?**

End at midnight on the 8th. In the Usage and Cost Analytics API (beta), this Python SDK call covers the first week of September 2026:

```python
client = anthropic.Anthropic()

week = client.beta.organization.analytics.usage.list(
    starting_at="2026-09-01T00:00:00Z",
    ending_at="2026-09-08T00:00:00Z",
    time_bucket_width="1d",
    group_by=["model"],
)

for row in week:
    print(row.group.model, row.starting_at, row.usage.total_tokens)
```

`time_bucket_width="1d"` splits the range into days, and `group_by=["model"]` splits it by model. You get one row for each model and day that has usage, and the order is largest `total_tokens` first rather than chronological.